A single-slide .pptx covering a sector's recent funding round activity, with key takeaways and sourcing from S&P Capital IQ, is what Claude is said to return for a question such as "What deals closed in AI/ML this month?" That question is the example prompt for the industry deal flow digest in the marketplace listing of the S&P Global plugin.